Step 1 of the Early Reachability Audit in Anthropic's Claude Security plugin for Claude Code is titled "Record the pin and fix the reachability rule". It directs Claude to write down the pin supplied in its starting instructions, because every reachability claim in the audit is relative to that pin. When stage 1 of the attack-surface-analysis pipeline has left a handoff, Claude compares the handoff's pin with its own before using anything else the handoff contains.